A regional sales director at a packaging supplier has inherited twelve deals from a colleague who left. The story of each one is scattered across old email threads, meeting notes, phone calls and entries in the customer database, and she wants to ask an assistant about them instead of piecing them together by hand.

Backstory is a plugin in the Claude marketplace, listed at claude.com/marketplace/plugins/backstory with the tagline "Get answers on every deal." It connects Claude to a team's deal and account history. According to the listing, that history takes in every email, meeting, call, and CRM record, where CRM means the customer relationship management system in which a sales team keeps its records. Those are the four kinds of material the director is trying to gather. The listing page has an "Add to Claude" link, which opens in a new tab.